`reconciliation` is a skill in the Finance plugin for Claude that reconciles accounts. Its method is to compare GL (general ledger) balances to subledgers, bank statements or third-party data. The plugin's marketplace listing points to several uses for it, including bank reconciliations, GL-to-subledger reconciliations and intercompany reconciliations.